Suppose a troubleshooting step asks whether your Claude Enterprise MCP tunnel shows **Needs certificate**, and you have to find the page that displays it. The person who opens that page is someone with the Owner or Primary Owner role in the organization. They go to https://claude.ai/admin-settings/tunnels in claude.ai and open the tunnel from there. In the claude.ai menus, that location is named **Organization settings > Tunnels**.